**The connection dropped, and the user came back tomorrow**

On a train, a comic-book writer asks her scripting app's agent to restructure issue three. The train enters a tunnel and the live feed dies. Next morning she wants to see what happened and continue with the same draft files. The developer had planned to log every message to his own database as insurance.

With Claude Managed Agents, in beta, the service keeps the event history of a session, the running agent instance. Events are the user turns, tool results and status updates exchanged with the agent, and the application can fetch that history in full to rebuild her view.

Sessions are also stateful. The filesystem and the conversation history persist across multiple interactions, so her follow-up goes to the same session as another user event, with yesterday's files and discussion still there.